**One key for the product, another for administration**

A developer at a travel-booking company maintains an itinerary chatbot on the Claude API. He is now asked to write an onboarding script that manages the company's members and workspaces, and he plans to reuse the key from the chatbot's configuration.

A Claude Console organization, the kind used for building with the Claude API, has two kinds of key for these two jobs. Developer API keys call Claude, in one workspace or in several. A workspace is the division of the organization where a request runs. Console Admin API keys manage the whole organization, and only admins create them.

The chatbot keeps its Developer API key. The onboarding script uses a Console Admin API key with the Admin API, which manages members, workspaces, and Developer API keys. If his organization role is developer, he has to ask an admin to create that key.